**Q: With Full content tracing on the Claude API, Anthropic still controls who can read the exported prompts and how long they're kept, right?**

That assumption is wrong for the exported copy. Full content is the OpenTelemetry content mode in which spans from the Claude API or the Anthropic SDK include model prompts and responses. Once that content reaches your observability platform, the platform stores it under its own access settings and its own retention settings. Those settings decide who can open the conversations there and how long they remain. Review them on the observability platform and confirm that they meet your organization's requirements. The default mode, Metadata only, leaves prompts and responses out of the spans.